Players of a text adventure built on Claude Managed Agents report a bug. When the narrator is interrupted mid-sentence, the typing cursor keeps blinking forever. The developer's code removes the cursor only when the finished message shows up.

The live narration comes from event deltas (beta), which preview text before the buffered `agent.message` is emitted. If a turn errors or is interrupted, that buffered event might never arrive. The `span.model_request_end` event, which marks the end of a model request, still does.

That makes it the place for cleanup. On `span.model_request_end`, the client should close every preview that its buffered event has not yet reconciled, since no further deltas are coming for it. The game keeps a set of open preview IDs, removes one when its `agent.message` arrives, and stops the cursor on any that remain at `span.model_request_end`.